# Decision guide: Claude account or third-party platform for the Claude Office add-ins

Claude for Excel, PowerPoint, Word and Outlook can run on a Claude account sign-in or on a third-party platform: Bedrock direct, Vertex AI direct, Foundry direct, or an LLM gateway.

**Who should route the traffic?** A Claude account connects the add-ins directly to Anthropic, unless the user signs in to an organization that manages them from the Enterprise Admin Console. A third-party platform sends inference to your organization's infrastructure, with routing and logging under your IT team's control. Members of an organization managed from the Enterprise Admin Console should read the third-party rules below as their own.

**Do you only need the core work?** Either choice covers chat with a spreadsheet, deck, document or email; reading and editing cells, slides, formulas and document text; and reading, searching and triaging Outlook mail and calendar.

**Do you need working across apps, dictation or PowerPoint icon search?** These come with a Claude account and are missing on third-party platforms, where Claude draws icons from shapes instead.

**Do you need web search or code execution?** Both work with a Claude account. Elsewhere, availability depends on the path and on the provider allowing it:

| Destination | Web search | Code execution |
| - | - | - |
| Bedrock | No | No |
| Vertex AI, direct or detected behind a gateway | Yes | No |
| Foundry, direct or detected behind a gateway | Yes | Only on deployments hosted on Anthropic, not on Azure |
| Anthropic API, detected behind a gateway | Yes | Yes |

The add-in checks availability on connecting and whenever the user changes models. When your path lacks something your team needs, ask your Claude admin which sign-in path suits the organization.